**Q: With the Zoom Video SDK for Web, I display shares through `attachShareView`. When the share ends, `detachShareView` always hands back one element, so I can just call `.remove()` on the result, right?**

Not safely. The result of `await stream.detachShareView(userId)` may be an array of elements or a single element. The example in the Zoom plugin's screen-share guide handles both cases: it tests the result with `Array.isArray`, removes each element if it is an array, and otherwise removes the single element if there is one.

```javascript
const elements = await stream.detachShareView(userId);
if (Array.isArray(elements)) {
  elements.forEach(e => e.remove());
} else if (elements) {
  elements.remove();
}
```

This code runs when `active-share-change` reports `'Inactive'`. It belongs to the VideoPlayer-based receiving method, available in SDK 2.2.10 and later.